A student trying out Terraform for a course project wants a small sample from a large memory store. He needs ten entries to see what the data looks like and would rather not pull the entire listing.

The `anthropic_beta_bedrock_memories` data source in the Anthropic Terraform provider takes an optional number, `max_items`, that sets the maximum number of items to fetch.

```hcl
data "anthropic_beta_bedrock_memories" "sample" {
  memory_store_id = "memstore_..."
  max_items       = 10
}
```

The value `0` can surprise a newcomer. It does not mean that nothing is fetched. If `max_items` is 0, or is left unset, all items are fetched. The student therefore needs a positive number to get a cap, and he can delete the line or set it to 0 once he wants the full listing.